**Matching seats to coding needs on a legacy Claude Enterprise plan**

Consider a team where only some people have coding workflows, on a Claude Enterprise plan that still has the two legacy seat types. The team doesn't have to put everyone on the same one. Members who only use Claude in the web, desktop, and mobile apps are covered by the Chat seat. Those who need all of that and Claude Code as well belong on the Chat + Claude Code seat.